**Answers that do not line up with their questions**

A data engineer wrote a small script that reads a notebook log and pairs the first question with the first answer, the second with the second, and so on. The output matches a question about Uber with figures from Lyft.

Position is the wrong thing to rely on with LlamaIndex's Python `SubQuestionQueryEngine`, which splits one query into sub-questions for per-document tools. In the Claude Cookbook notebook "SubQuestionQueryEngine" (March 1, 2024, LLM `claude-opus-5-5`), this call logged its answers in a different order from its questions:

```python
response = await sub_question_query_engine.aquery("Compare the investments made by Uber and Lyft")
```

The questions were listed as Uber, Uber, Lyft, Lyft. The answers arrived as `uber_10k`, `lyft_10k`, `uber_10k`, `lyft_10k`. The bracketed prefix, such as `[lyft_10k] A:`, identifies the tool. Each tool received two questions, so the engineer still has to read the answer text to pair it with the right one.